An Enterprise Admin API key with the `write:members` scope works only in the Claude Enterprise organization where it was created. Each linked organization therefore needs its own key, and that organization's primary owner creates it. For the beta sign-out endpoint, `POST /v1/organizations/users/{user_id}/sign_out`, create the key before it is needed. Selecting `read:members` as well lets the same key look members up by email address.